**Is there a way to use eno.vn from inside Claude Code?**

Yes. Eno.vn is a plugin listed in the Claude plugin marketplace, and it brings eno.vn, a marketplace in Vietnam, into Claude Code. It covers three broad kinds of work. You can search the marketplace, you can answer your chats and offers, and you can run your own eno.vn shop. That mix makes it relevant to both sides of a deal: someone looking for a listing and someone who sells on the site. The plugin's marketplace page carries an "Add to Claude" button.